**Q: If I hand Claude a job without breaking it into steps myself, what is it supposed to take care of?**

The Claude changelog describes a feature built on that division of labor. Its wording is: "Describe what needs to get done and Claude manages the work: it scopes, runs parallel threads, reviews, and assembles."

In this feature, your part is the description of what needs to get done. The changelog assigns four activities to Claude: scoping the work, running parallel threads, reviewing, and assembling. Parallel threads also appear in the changelog's description of the new Projects, where Claude runs related work as parallel threads, in beta on Team and Enterprise plans.